**Argument order of `vaults.credentials.create` in Ruby (Claude Managed Agents)**

`client.beta.vaults.credentials.create` takes the vault's ID first, as a positional argument, followed by the keywords `display_name:` and `auth:`. The method belongs to the beta Managed Agents API in the Ruby SDK and stores one credential in a vault, the holder of MCP server credentials. `display_name` names the credential, and the `auth` hash describes the secret.

```ruby
credential = client.beta.vaults.credentials.create(
  vault.id,
  display_name: "Alice's Slack",
  auth: {
    type: "mcp_oauth",
    mcp_server_url: "https://mcp.slack.com/mcp",
    access_token: "xoxp-...",
    expires_at: "2026-04-15T00:00:00Z",
    refresh: {
      token_endpoint: "https://slack.com/api/oauth.v2.access",
      client_id: "1234567890.0987654321",
      scope: "channels:read chat:write",
      refresh_token: "xoxe-1-...",
      token_endpoint_auth: {type: "client_secret_post", client_secret: "abc123..."}
    }
  }
)
```